`cache_control` is one of the two optional fields on a `search_result` block in the Claude API, the other being `citations`. It is an object that holds cache control settings for the block of citable content, for example `{"type": "ephemeral"}`.

```json
{
  "type": "search_result",
  "source": "https://example.com/article",
  "title": "Article Title",
  "content": [{"type": "text", "text": "Article text"}],
  "citations": {"enabled": true},
  "cache_control": {"type": "ephemeral"}
}
```